**Q: My connector is listed in `.mcp.json`. That should earn a ✓ in the corporate-legal setup check, shouldn't it?**

No, a listing isn't enough. The cold-start-interview skill in Anthropic's corporate-legal plugin separates two states: a connector listed in `.mcp.json` is *available*, while one that is actually responding is *connected*. The skill warns that confusing them "destroys trust." It tells Claude to test the connection where possible by calling a simple MCP tool, such as a list or a search, and to report ✓ only when that call gets a successful response. The rule is stated flatly: "Never report ✓ based on configuration alone."